**Enrollment URL or action URL**

Enrollment URLs and action URLs are two kinds of link for sending a user profile's end customer to the Verification Portal, and the platform decides which one to create. The enrollment URL belongs to Claude Platform on AWS and is created with `POST /v1/user_profiles/{user_profile_id}/enrollment_url` in the beta User Profiles API. The action URL takes its place on the Claude API.